Building a live status board for a coworking space, a hobbyist programmer already has a token and an ID from Zoom's portal but cannot tell where to put them when opening the live connection.

The Zoom plugin's guide "Retrieve Meeting Details and Subscribe to Events" (anthropics/knowledge-work-plugins) passes both as query parameters in its WebSocket example. The `subscriptionId` parameter carries the ID of the WebSocket Event Subscription configured in the Zoom Marketplace portal. The `access_token` parameter carries the Server-to-Server OAuth access token that authenticates the connection, returned by the example's `getAccessToken()` function.

```javascript
const accessToken = await getAccessToken();
const subscriptionId = process.env.ZOOM_WEBSOCKET_SUBSCRIPTION_ID;

const wsUrl = `wss://ws.zoom.us/ws?subscriptionId=${subscriptionId}&access_token=${accessToken}`;

ws = new WebSocket(wsUrl);
```

Here `WebSocket` comes from `require('ws')`. The URL is the only argument given to the constructor, so the example sends its credentials entirely in the address.